**Q: Who can get Claude Tag, and is the channel-context update out yet?**

Claude Tag, which lets a team add Claude to a Slack channel, is available for Claude Teams and Enterprise customers. The update is out. Anthropic announced it on August 13, 2026 and said it was live that day across Claude Tag. This is the update under which Claude uses context from across the channel, along with its memory and users' standing instructions, to decide when to contribute, instead of judging one message at a time.